The "ROI Analysis" part of `hiring_decision.md`, a sample hiring report in anthropics/claude-cookbooks, estimates return on investment for three senior hires at the fictional TechStart Inc. It applies a senior productivity multiplier of 1.5x versus junior, so a 12% headcount increase, from 25 to 28 engineers, becomes an effective capacity increase of about 18%. Three revenue scenarios follow: accelerated product development, technical debt reduction, and quality improvements that reduce churn. Conservative, moderate and optimistic payback periods come from dividing the first-year investment by the annual impact.